A finance partner at a retail firm, Tomás, has to defend next year's budget for developer tooling before a skeptical review committee. He needs a way to limit who spends what, and he needs evidence that will survive hard questioning.

The webinar "How to control costs and show ROI for Claude Code on Google Cloud" treats these needs in sequence. First, the presenters configure the Claude apps gateway on Google Cloud to govern spend and access. Then they show how to take the data that the gateway produces and turn it into "a business case that holds up under scrutiny." The two halves are linked, since the same gateway that governs spend and access is also where the data for the business case comes from. Tomás and his engineering counterpart can follow the configuration and then the argument built on it.